`organization_id`, with values like `org_abc123`, is a deprecated field on chats in the Claude Compliance API List chats response (`GET /v1/compliance/apps/chats`). The same chat object also carries `organization_uuid`, which is not marked deprecated and gives the UUID of the organization that the chat belongs to, for example `abcdef01-2345-6789-abcd-ef0123456789`.